**Which host npm-based Claude Code features need**

Launching an MCP server with `npx`, installing an npm-source plugin, and pulling in a plugin's Node.js dependencies all lead Claude Code to one host. Installing Claude Code with npm or bun draws on that same package registry, except where an organization runs a mirror of it. The host to add to proxy and firewall allowlists for these tasks is `registry.npmjs.org`.